A malformed message request from an MCP App to Claude shows up in one of two ways: as a rejected promise, or as a result that carries an error flag. Whenever that flag is set, the app's view (its rendered UI in Claude) should regard the message as one that Claude didn't accept, and it can show text such as "Claude didn't take the request." The flag is the `isError` field, with the value `true`, on the result that `app.sendMessage` returns.